Daniel is a postdoctoral researcher who studies AI alignment, and his next experiment requires sending many prompts to Claude from his own code. Everything he has found about getting started talks about organizations building products. He isn't building a product, and he wonders whether a path exists for someone whose purpose is research.

There is one: the External Researcher Access Program. It is the route for alignment researchers who are interested in accessing the Claude API for AI alignment research purposes, which describes Daniel's case. His next step is to read the Claude Help Center article titled "What is the External Researcher Access Program?" to learn more about accessing the API this way. Organizations interested in building with the Claude API follow the general route of creating a Claude Console account.